Even after Claude or another AI has matched your past results, the report built on new data is still yours to answer for. You go on asking whether the figures fit what you know, you own the finished product, and you stay open about how AI was involved. Claude Academy's Claude 101 course states the principle directly: validating an AI approach to analysis gives you confidence to work from, while responsibility stays with you.